A community garden volunteer tracks her watering counts in a tile on her iPhone. She is about to ask Claude to add a forecast from a weather website to it.

That request will erase her counts. In custom widgets made with Claude for iOS (in beta on Pro, Max, and Ultra), entered data is lost when a change adds a site or more access. It is also lost when a change removes a connected app, location, Claude, or content from a scheduled task or a chat.

Connected apps carry the same risk. Disconnecting or turning off an app the widget uses wipes the entries, and so does taking back the widget's access to an app. For an app used by the widget's scheduled task, the loss happens if Claude listed that app in the widget. She should note her counts before asking.